# Worked Example: Matching Plugins to a TypeScript and React Project

Consider a hypothetical team whose application is written in TypeScript with React. The team commits to Git, merges through pull requests (PRs), and is onboarding a new developer. Someone asks Claude Code, "recommend automations for this project", one of the usage prompts of the claude-code-setup plugin from anthropics/claude-plugins-official. That plugin's claude-automation-recommender skill has a quick reference that maps codebase signals to official plugins, and five rows match.

1. **Language.** A TypeScript project maps to typescript-lsp, a language server plugin. Had the code been Python, the match would be pyright-lsp, and for Go it would be gopls-lsp.
2. **Framework.** React shares a row with Vue and Angular, and all three map to frontend-design. This UI development plugin is described as delivering production-grade UI that avoids generic aesthetics.
3. **Review process.** A PR-based workflow maps to pr-review-toolkit, with its specialized review agents for code, tests and types. A second official plugin, code-review, performs automated multi-agent review with confidence scoring, but it is not the one named for this signal.
4. **Version control.** Git commits map to commit-commands, the Git workflow plugin that adds `/commit` and `/commit-push-pr`.
5. **The new developer.** Learning or onboarding maps to explanatory-output-style, which gives educational insights about code choices. The official catalog also has learning-output-style for interactive learning, which requests contributions at decision points.

The skill is read-only, so the analysis changes no files. The team installs the plugins it wants with commands such as:

```bash
/plugin install typescript-lsp
/plugin install pr-review-toolkit
```